**How to Start Using Benchling in Claude**

The Benchling connector brings the scientific AI of Benchling, an R&D platform, directly into Claude for research work. Getting started involves one prerequisite on the Benchling side and a visit to the Claude marketplace.

1. **Check the Benchling account first.** The connector works only if AI Chat is enabled in your Benchling account. Confirm this before trying to use the connector in Claude.

2. **Open the marketplace page.** The connector's listing is at claude.com/marketplace/plugins/benchling. The page carries an "Add to Claude" link, which opens in a new tab.

3. **Learn the tool names.** The connector supplies three tools:

```
benchling_agent
benchling_task_status
benchling_agent_edit_entry
```

4. **Ask about your research.** The connector is intended for complex research questions. It replies with structured, traceable answers, and the material for those answers is your own Benchling data.

When judging the results, keep in mind whose promise is on the page. The Benchling listing states that its answers have a depth in the scientific domain that general AI tools can't match, and that statement is the listing's claim about the product.

If you are preparing the connector for colleagues, the first step applies to them as well, because the requirement is that AI Chat be enabled in the user's Benchling account.